**What's the ZDR and HIPAA status of Managed Agents, scheduled deployments included?**

Not eligible for either, with one exception on the ZDR side. Claude Managed Agents (beta) falls outside zero data retention (ZDR) because sessions are stateful resources: their transcripts persist until you delete them. That includes the sessions a scheduled deployment starts on its cron schedule. The exception is self-hosted Managed Agents under Legacy ZDR. HIPAA ineligibility applies to all Managed Agents sub-features, so scheduled deployments are included in it. The applicable endpoints are `/v1/agents`, `/v1/sessions` and `/v1/environments`.